**Response `model` can differ from request `model` under `fallbacks`**

`model` at the top level of a Claude Messages API response names the model that actually produced the message. When the request included the beta `fallbacks` parameter, this may be the fallback model instead of the one requested. A call addressed to `claude-fable-5-2` with Claude Opus 4.8 as its fallback can thus report either model in this field.

```bash
# Which model produced the message
echo "$response" | jq -r '.model'
```